An operations manager looks after her company's use of Claude in Slack. One team works heavily with it in a private channel, and she wants to cap what that channel spends.

The changelog for Claude Code 2.1.286 records a Claude Tag addition that allows this. Claude Tag's spend limits page, found in admin settings, gained an Add channel button. With it, a limit can be set on any channel, including a private one.

The channel can be identified in either of two ways: by its channel ID or by its Slack link. She gets one of these for the team's channel, opens the spend limits page in admin settings, uses Add channel, supplies the ID or link, and sets the limit. The button is not restricted to private channels, so she can use it for any other channel too.